A place on the organization's desktop extension allowlist does not guarantee that an extension can run in Claude Desktop, because one organization option stops all of them, allowlisted or not. That option is "Block all desktop extensions". The Compliance API feed (`GET /v1/compliance/activities`) shows when it was chosen or cleared: after the change, true indicates the block is in place, while null or false indicates it is not. The update type to search for is `claude_desktop_extensions_blocked`.